Before installing anything, Amara likes to know which outside service it talks to. She does the bookkeeping and computer setup for her sister's Etsy jewellery shop, and her sister has asked her to look over a Claude add-on that rewrites listing titles and tags.

The add-on is SEO Optimize Listing for Etsy, a plugin in the Claude marketplace. Under "What's included", its marketplace page names one connector, meaning a link to an outside service: Makebox, which connects to `mcp.makebox.ai`. That is the address Amara was looking for.

MakeBox also comes up in one of the plugin's skills. The write-title-and-tags skill uses MakeBox keyword data when the seller is signed in, and it shows the source of each keyword. Amara can tell her sister that the MakeBox keyword data for titles and tags depends on being signed in.